Collecting preview fragments on a Claude Managed Agents stream and swapping them for the final `agent.message` is manual work in some SDKs and ready-made in others. Outside Python, TypeScript and Go, a client applies this accumulate-and-reconcile pattern itself, handling the generated event types for `event_start`, `event_delta` and the buffered message. In those three languages, the SDK already ships the logic for live previews as an accumulator helper.